The PHP developer behind a community garden portal keeps a hard-coded list of "risky" tool names to decide which agent actions the coordinator should review. Calls outside the list sometimes sit waiting.

In a Claude Managed Agents (beta) session with async tools, where the agent keeps working while calls are open, the event itself says when review is needed. Each of the three tool call events, `agent.tool_use`, `agent.mcp_tool_use` and `agent.custom_tool_use`, can have `evaluated_permission` set to `ask`. PHP and Java name the field `evaluatedPermission`; C# and Go name it `EvaluatedPermission`.

When the value is `ask`, the portal shows the call to the coordinator, goes on reading the stream, and sends a `user.tool_confirmation` event with her decision. The agent's other work doesn't stop while that one call waits.